**When an MCP server must declare `$schema`**

A Model Context Protocol (MCP) server that emits a schema in a dialect other than JSON Schema 2020-12, draft-07 for example, cannot leave that choice implicit. It is required to state the dialect in a `$schema` field. Otherwise the server's default output has to conform to 2020-12. Both server-side MUST rules are part of the implementation requirements in SEP-1613, created on 2025-10-06. For changes made since that proposal was finalized, the current specification is the place to look.